The teaser skill in the Investment Banking plugin of Anthropic's anthropics/financial-services repository ends its anonymous one-page teaser with a financial summary and a transaction overview. The financial summary template has five rows: revenue, revenue growth as CAGR (compound annual growth rate), EBITDA (earnings before interest, taxes, depreciation and amortization), EBITDA margin and employees. The transaction overview is 2-3 sentences. It states what is being offered (100% sale, majority stake or growth equity), the indicative timeline, and contact information for expressions of interest.